**I'm new to the Zoom Windows Meeting SDK. I want to show who hasn't been put in a breakout room yet, and mark which of those people is me. Where do I start?**

Both calls are on `IBOData`, the Data role interface for reading breakout room information. `GetUnassignedUserList()` returns the IDs of users not assigned to any breakout room, and `IsBOUserMyself(userId)` tells you whether an ID belongs to the current user. The Zoom plugin's breakout rooms example counts either a null list or a `GetCount()` of 0 as "no unassigned users":

```cpp
IList<const zchar_t*>* unassigned = data->GetUnassignedUserList();
if (!unassigned || unassigned->GetCount() == 0) {
    std::cout << "[BO] No unassigned users" << std::endl;
    return;
}
for (int i = 0; i < unassigned->GetCount(); i++) {
    const zchar_t* userId = unassigned->GetItem(i);
    std::wcout << L"  - " << data->GetBOUserName(userId);
    if (data->IsBOUserMyself(userId)) {
        std::wcout << L" (me)";
    }
    std::wcout << std::endl;
}
```